"Loud guardrails on anything that needs a specialist" is how Anthropic describes the limits built into one Claude plugin for lawyers. Its eight task areas are invention intake screening, portfolio tracking, IP clause review, open-source software (OSS) compliance, takedowns under the DMCA, drafting and responding to cease-and-desist letters, freedom-to-operate (FTO) triage, and trademark clearance. This intellectual property plugin is named IP Legal.